No MCP server wrapper surrounds a custom tool in Claude Managed Agents (beta), where a weather function is listed directly on the agent as `{"type": "custom", ...}`. If you are migrating from the Claude Agent SDK, you drop the code that packaged the function as an SDK MCP server. In Python, look under `mcp_servers` for a call like `create_sdk_mcp_server("weather", "1.0", tools=[get_weather])`. In TypeScript, look under `mcpServers` for `createSdkMcpServer({ name: "weather", version: "1.0", tools: [getWeather] })`.